A newly promoted sales director at a logistics firm wants to know which tools cover the numbers side of her job: how healthy the open deals are, what she can promise for the quarter, and why deals are lost. The sales plugin in Anthropic's knowledge-work-plugins GitHub repository groups six skills for this under "Pipeline and forecast": `pipeline-review`, `crm-hygiene-check`, `forecast`, `team-pipeline`, `rep-context` and `win-loss-review`. The pipeline is the set of open deals. The plugin is designed primarily for Cowork, Anthropic's agentic desktop application, and also works in Claude Code. She can install it with these commands:

```bash
claude plugin marketplace add anthropics/knowledge-work-plugins
claude plugin install sales@knowledge-work-plugins
```

Each of the six skills then runs when her request matches it, or when she calls it directly by name.